The creation response of the Message Batches API, Claude's interface for processing Messages requests asynchronously, reports the state of the new batch and includes no model output. Its `processing_status` is `"in_progress"`, while `results_url`, `ended_at` and `cancel_initiated_at` are all `null`. For a batch of two requests, `request_counts` places both under `processing` and shows 0 in the other four counters. These fields look like this:

```json
{
  "processing_status": "in_progress",
  "request_counts": {
    "processing": 2,
    "succeeded": 0,
    "errored": 0,
    "canceled": 0,
    "expired": 0
  },
  "ended_at": null,
  "cancel_initiated_at": null,
  "results_url": null
}
```